**A 90-day practice streak resets to zero**

Henrik teaches cello and logged his own practice days in a tile Claude built for his iPhone. After using Log out of all devices, he signed back in and found the streak empty.

Widgets made with Claude for iOS (beta on Pro, Max, and Ultra plans) save entered data on the device, and several events erase it:

- Signing out of Claude, or the session ending, for example when it expires or Log out of all devices is used
- Deleting the Claude app
- Moving to a new device
- Deleting the widget or its artifact

Henrik's session ended, so his streak was lost. Since widget entries aren't in device backups either, a backup won't return it. Before a sign-out, an app deletion, or a phone upgrade, he can note down any number he wants to keep.